`"ttl": "1h"` extends the lifetime of automatically cached Claude prompts from the default 5 minutes to 1 hour. It goes inside the top-level `cache_control` field of a Messages API request:

```json
{ "cache_control": { "type": "ephemeral", "ttl": "1h" } }
```

The longer TTL (time to live) raises the write price. One-hour cache writes cost 2 times the base input token price, while 5-minute writes cost 1.25 times. For Claude Sonnet 5.6, with base input at $2 per million tokens, that is $4 against $2.50.